**Why do the Python snippets wrap the `messages.append` call in an `if`? Surely a paused response always has something in it?**

It might have no finished block at all. With Resumable Messages, the Claude API beta behind the `resumption-2026-10-08` header, `content` holds only complete blocks. A turn can pause while its very first block is still being written, which leaves nothing to send back. In that case the resuming request keeps `messages` exactly as it was and only adds the resumption token. The Python SDK pattern covers this with a guard, where `paused` is the final message of the paused response:

```python
if paused.content:
    messages.append({"role": "assistant", "content": paused.content})
```

Don't fill the gap with items from `incomplete_content`; the API replays the unfinished block when you resume.